# How to add hooks to a Claude Code plugin from a file and inline

This procedure gives a Claude Code plugin two hooks: a `PreToolUse` hook kept in a separate file, and a `PostToolUse` hook written directly in the manifest, `.claude-plugin/plugin.json`. Both rest on an event map, which is an object whose keys are hook events such as `PreToolUse`.

**1. Create the hooks file.** Save this as `config/extra-hooks.json`. The event map must sit under a top-level `"hooks"` key, which is the shape that `hooks/hooks.json` uses. Without that outer key, the file fails to load.

```json
{
  "hooks": {
    "PreToolUse": [
      {
        "matcher": "Bash",
        "hooks": [
          { "type": "command", "command": "\"${CLAUDE_PLUGIN_ROOT}\"/scripts/check-command.sh" }
        ]
      }
    ]
  }
}
```

**2. Declare both hooks in the manifest.** The manifest's `hooks` key accepts a `.json` path, an inline object, or an array holding both kinds. Use the array here:

```json
{
  "hooks": [
    "./config/extra-hooks.json",
    {
      "PostToolUse": [
        {
          "matcher": "Write|Edit",
          "hooks": [
            { "type": "command", "command": "\"${CLAUDE_PLUGIN_ROOT}\"/scripts/format.sh" }
          ]
        }
      ]
    }
  ]
}
```

**3. Leave the wrapper off the inline entry.** The second array element begins directly with `PostToolUse`. An inline hooks object has the same shape as `hooks` in `settings.json`, so it is the event map itself. The wrapper belongs to files only.

**4. Check for an existing `hooks/hooks.json`.** When the plugin contains that file, Claude Code merges it with whatever the manifest declares. You do not need to move its hooks elsewhere in order to add the two above.

The file path in step 2 is relative to the plugin root and has to start with `./`.